**The `description` of an MCP server prompt**

The description of an MCP server prompt tells users what that pre-built instruction does, and every prompt should include a clear one. In a Python MCP server it is passed as the `description` argument of the `@mcp.prompt()` decorator, next to `name`. The prompt named "format" shows the idea:

```python
@mcp.prompt(
    name="format",
    description="Rewrites the contents of the document in Markdown format."
)
```